A contract register, client documentation, a due diligence review and a matter tracker are the examples given on the Claude marketplace of HighQ material that Claude can reach. Data of this kind is pulled from the iSheets, folders and files of matters a team already manages in HighQ. The retrieval is done by the marketplace plugin called HighQ.